**Q: I was going to write one big prompt that puts the P&L, the KPIs and everything else on a single tab, all in the first attempt. Is that a good way to use Claude's Excel Skill?**

The Claude Cookbook notebook "Claude Skills for financial applications" (October 15, 2025) advises otherwise on both counts, based on its authors' testing. Give each sheet one specific purpose, such as P&L, metrics or charts. Then add complexity incrementally: start simple, and enhance afterwards.

Its dashboard example, generated with the `xlsx` Skill through a beta Python request to `claude-sonnet-5-5`, shows the split. The "P&L Summary" sheet holds the quarterly Profit & Loss table with a revenue bar chart, while figures such as total revenue and average quarterly revenue go on a separate "Key Metrics" sheet.